**Which Claude Managed Agents resources does the SDK expose on Amazon Bedrock? A guide I read names things differently from what I've seen for Bedrock.**

The SDK supports three resources in the Amazon Bedrock beta: agents, sessions and memory stores. In Python and TypeScript you reach them like this:

| Resource | Python | TypeScript |
| --- | --- | --- |
| Agents | `client.beta.agents` | `client.beta.agents` |
| Sessions | `client.beta.sessions` | `client.beta.sessions` |
| Memory stores | `client.beta.memory_stores` | `client.beta.memoryStores` |

Where another Claude Managed Agents guide shows a different name, use the Bedrock one. Those guides describe the Claude API, so their names don't override these when your requests go to Amazon Bedrock.